In rfq-to-quote, a Claude for Manufacturing skill, machine hours come from a ladder that runs from routing to recorded actuals to geometry-derived hours to first principles, and missing inputs change where they come from. Without Fusion Manufacturing (CAM), only the feature path is used, and the label says so. Without plant cutting data, the CAM path runs on library feeds, labelled `fusion_default`, at rung 4. Without routings and actuals, those tabs are named as missing and the ladder starts at rung 3.